**New to Claude Managed Agents. The docs keep saying "session budget." Is that a spending alert or does it actually stop anything?**

It stops work. A session budget is an optional hard ceiling on spend that you set when you create a session in Claude Managed Agents, which is in beta under the header `managed-agents-2026-04-01`. While the session runs, the platform continuously prices everything it consumes at public list rates. That running total is called the session's list cost. Once the list cost reaches the budget, the platform issues no new model requests for that session. A request already in flight when the cap is crossed still finishes, so the final total can land a fraction above the number you chose.